Four compliance references govern consent in a draft trial protocol: 21 CFR Part 50, ICH-GCP E6(R2), institutional review board (IRB) requirements and, where the study is in the US, HIPAA Authorization. The paperwork consists of an informed consent form, or ICF, for adult participants, assent for anyone younger than 18 years, and optional consents for genetic research and for future specimen or data use. Both lists come from subsection 10.1, Informed Consent Process, in the clinical-trial-protocol skill of Anthropic's anthropics/healthcare GitHub repository.